Hana does data analysis in Claude Code with six Model Context Protocol (MCP) servers connected. To save Claude from looking tools up, she plans to make all six load at the start of each session, even though she touches most of them once a week.

The setting she has in mind is `"alwaysLoad": true` in a server's configuration. It exempts that server from tool search, the default behavior in which MCP tools are deferred and discovered on demand. It is intended for a small number of tools that Claude needs on every turn. The reason is cost in context: every tool loaded upfront occupies space that her conversation could otherwise use.

If her database server has a few tools that Claude uses in each exchange, Hana can set `alwaysLoad` to `true` on that server alone and leave the other five to tool search.